Running an app or agent of one's own on the Claude Platform no longer requires adding a payment method for people who subscribe to certain Claude plans. What covers that usage is a credit for the API that arrives each month as part of the subscription. Anthropic includes this monthly API credit with the Max, Ultra, and Team plans, as it announced in October 2026.